**The manual MCP tunnel flow**

The manual flow deploys MCP tunnels for Claude Platform (research preview) without programmatic access, meaning no setup component authenticates through Workload Identity Federation. The operator handles three tasks: getting the tunnel token from the Claude Console, generating a certificate authority (CA) and a server certificate, and registering the CA in the Console. The host needs Docker and Docker Compose, and this flow adds one further requirement: `openssl` version 1.1.1 or later.